The `build-zoom-virtual-agent` skill, the Zoom Virtual Agent reference in the partner-built Zoom plugin for Claude (GitHub repository anthropics/knowledge-work-plugins), declares four trigger phrases in the frontmatter of its SKILL.md file. They are "virtual agent", "zva", "virtual assistant sdk" and "knowledge base sync", all written in lowercase. The declaration looks like this:

```yaml
triggers:
  - "virtual agent"
  - "zva"
  - "virtual assistant sdk"
  - "knowledge base sync"
```